Accepting terms and changing a policy solve separate problems in Enterprise Frontier Safeguards (EFS), which is in beta. The terms, accepted by an Organization Admin, address a missing approval from Anthropic, and your Anthropic account team is the contact when the terms aren't offered. A policy change, requested from an admin, addresses an organization rule that demands review; a possible sign of that rule is **Ineligible** on the **Enterprise Frontier Safeguards** card in the Claude Console. Both the approval and a policy without that rule are needed before your organization can turn off Anthropic Human Review.